Ravi is new on a web team and follows an onboarding note that says to type `/mcp__github__list_prs` in Claude Code. When he opens the command list, he finds no entry spelled that way, only names with a colon and `(MCP)` after them. He wonders whether the note is outdated.

Both spellings refer to the same thing. Model Context Protocol (MCP) servers can expose prompts, which Claude Code offers as commands. In the list that appears after typing `/`, each prompt is shown in this pattern:

```text
/servername:promptname (MCP)
```

Typing this other form runs the prompt too:

```text
/mcp__servername__promptname
```

In the second form, any server-name character other than an ASCII letter, digit, underscore, or hyphen has to be replaced with `_`. His note's command uses that second form, with server `github` and prompt `list_prs`.